Halving a token bill on Claude Mythos 5 is possible for a verified organization without changing models. Take a workload of 4 million input tokens and 1 million output tokens: at the base rates of $10 and $50 per million it costs $40 plus $50, or $90. With a 50% discount on input and on output, the same workload costs $45. That discount comes from submitting the requests through the Batch API.